**Signing in to Claude Desktop at every launch on Linux**

Having to sign in each time the Claude desktop app opens on Linux, where it is in beta, points to the keyring. GNOME Keyring and KDE Wallet are examples of the desktop keyring that holds the sign-in, and the app needs to reach one that is unlocked. A locked keyring just needs unlocking. To test any repair, restart the app, sign in, quit, and start it again to see whether the sign-in was kept. The app flags this problem with the notice "Your sign-in won't be saved on this device".